The storage bill at a landscaping franchise keeps climbing because a nightly job copies every Claude chat into a bucket that nobody opens. Can it be switched off? With the Compliance API, the default is direct retrieval on demand with no parallel copy. An archive is called for only when data has to outlive its retention or deletion:

- A legal-hold or audit horizon exceeds 6 years for activity metadata or local session transcripts.
- The content-retention policy is shorter than the eDiscovery horizon.
- Local session transcripts must outlast a finite custom conversation retention period.
- Chat content or remote session transcripts must be kept after deletion, as under a legal hold.
- Claude Tag session transcripts must be retained.
- A workflow might issue a Compliance API hard-delete.

If none of the six applies, the developer can retire the job and query the API when a record is needed.